# Lesson: refusals and fallbacks in a model migration

A Messages API response from Claude can carry `stop_reason: "refusal"`, which marks a refused request. Two of the jobs done by the `claude-api` Agent Skill's `migrate` subcommand concern such responses: detecting them and retrying them.

**Starting the run.** The subcommand accepts a prose request. This one covers everything:

```text
/claude-api migrate this project to the latest Claude Opus model
```

If only part of the code should move, the prompt names the files or the directory:

```text
/claude-api migrate apps/api.py and apps/worker.py to the latest Claude Opus model
/claude-api migrate everything under src/ to the latest Claude Opus model
```

**Job one: refusal handling.** The skill inserts a check for `stop_reason: "refusal"` and places it ahead of the code that reads response content. Where a codebase already has fallback code that was written against earlier preview shapes, the skill updates that code.

**Job two: fallback setup.** The skill adds code that retries a refused request. Three mechanisms are possible: server-side fallback, typically written as `fallbacks: "default"`; the SDK middleware; or a fallback credit.

Fallback setup is tied to a specific list of eight target models:

| Family | Target models |
| --- | --- |
| Fable | Claude Fable 5.2, Claude Fable 5.1, Claude Fable 5 |
| Opus | Claude Opus 5.6, Claude Opus 5.5, Claude Opus 5 |
| Sonnet | Claude Sonnet 5.6, Claude Sonnet 5.5 |

**Check your understanding.** Is Claude Opus 4.8 among the fallback setup targets? It is not; the Opus entries are 5.6, 5.5 and 5.